Console Admin API key replacement ends in the Claude Console itself. This key is a stored secret that belongs to a Claude Console organization, not to a person, and it reaches the whole organization. After you have created a new key, switched your program to it and seen the calls succeed, one step remains: open the **Admin keys** page and delete the old key.